**If `protocol_complete.md` exists after Step 5 of the clinical-trial-protocol skill, the protocol must be whole, correct?**

Not necessarily. The skill, part of the anthropics/healthcare repository, handles a case in which concatenation completes but the follow-up verification finds issues. The Step 5 instructions then tell Claude to warn that the file was created but may be incomplete, to list the issues detected, and to ask the user to verify manually that all 12 sections are present:

```
Warning: Protocol concatenation completed but verification found issues.

The file waypoints/protocol_complete.md was created but may be incomplete.
Please manually verify that all 12 sections are present.

Issues detected: [list issues]
```

This warning is separate from the error that Step 5 specifies for a concatenation that fails outright.